Lucia, who keeps the books for her family's catering business, wants AI's help understanding last season's sales report. She has the file open and is about to drag it into a chat without rereading it.

Claude Academy's AI Fluency for Small Businesses course recommends a step before sharing: read through the document and mark anything you wouldn't want outside your business. The course gives four examples of what to look for:

- names
- contact details
- payment information
- proprietary pricing

The step matters because some AI tools use inputs to train future models. Lucia goes through the report line by line, highlighting client names, phone numbers, payment details, and the per-head rates she quotes. Those marks become her list of details to strip from a copy of the report before any of it goes to an AI tool.